The selection record is one of two records defined by the supplier-bid contract in Anthropic's claude-for-manufacturing plugin, published in the GitHub repository anthropics/claude-plugins-official. The `supplier-quote-request` skill writes it once per decision. That moment comes when the buyer says which supplier bid they chose, and only after the bid comparison has been on screen. The record follows the *Supplier send and selection* gate described in the plugin's `approval-gates.md`.